**Our iOS app uses the Zoom Video SDK, and I keep wondering when the mic and camera should come on. What does the Zoom plugin's join example do?**

It starts media after the `joinSession` call, audio first and video second. In the Zoom plugin for Claude, the iOS Session Join Pattern ends with these two lines, placed directly after `videoSDK.joinSession`:

```swift
try videoSDK.audioHelper.startAudio()
try videoSDK.videoHelper.startVideo()
```

The example's notes refine the timing: "Trigger media start after successful join callback when possible." In other words, the code shows the order of calls inline, while the advice is to tie `startAudio()` and `startVideo()` to the callback that reports a successful join wherever your app can do so.